The source value `./` in a marketplace listing entry means the root of the archive itself. Claude for Government does not support it in a marketplace archive (an upload holding several plugins, each in its own subdirectory), and such an entry adds nothing. For a repository laid out as a single plugin with its own marketplace file, remove the marketplace file and upload the repository as one plugin.